With a fresh read-only PagerDuty key copied from a colleague, Omar, the organization admin at a logistics company, needs to know where to put it so Claude can read incidents for his dispatch engineers.

It goes into Claude Tag's PagerDuty connector. The steps are:

1. Go to **Organization settings > Claude Tag > Claude's connectors**.
2. Click **Add** and select **PagerDuty**.
3. Fill in the connect form: the key goes in "Claude's API key", and "Allowed websites" is preset to `api.pagerduty.com` (EU service region accounts use `api.eu.pagerduty.com`).
4. Click **Connect** to save the connector.

Before step 4, Omar should remember that the first credential added for a service from this tab is on in every workspace and channel once saved. If he wants narrower reach, he checks where a new connector applies first.